**Picking a polling rate for MCP tasks in Claude Code**

*I'm new to writing MCP servers. Some of my tools finish in 20 seconds and others take half an hour. How often should I tell Claude Code to check on them?*

Choose by job length, with one minute as the dividing line. When your MCP (Model Context Protocol) server answers a tool call with a task, Claude Code polls it with `tasks/get`, and the `pollIntervalMs` field gives the milliseconds between those status checks.

For a job that runs longer than a minute, such as your half-hour tools, send a value from 10000 to 30000, so your server answers fewer status checks. For a shorter job, such as the 20-second ones, send 2000, so Claude gets the result sooner.